Nadia's Claude Code plugin updates a project's `README.md`. Her test case sets up that file in advance, Claude edits it properly, and still her check that the file is there fails every time.

The check she chose in `claude plugin eval` (Claude Code v2.1.269 or later) is the `file_exists` grader, which passes when a file Claude created matches a `path` glob. It counts only files created during the run. A file that the case's scaffold created, or that Claude only edited, is invisible to it.

Two alternatives work for an existing file. Nadia can grade its contents by giving a grader this `target` (or `focus`):

```yaml
target: { source: file, path: README.md }
```

She can also use a `tool_used` grader with `tool` set to `Edit`. It passes when the number of matching calls is between `min`, default 1, and `max`, default unlimited.